`fromEnv()` and `builder().apiKey(...)` are two ways that `AnthropicOkHttpClient` supplies credentials to a Claude API client in the Anthropic Java SDK, and they have different roles. `fromEnv()` resolves credentials from the environment and is preferred for local development, where a key should not be hardcoded. The `apiKey` form is kept for the narrow case in which one specific key must be injected.

```java
// Preferred for local development
AnthropicClient local = AnthropicOkHttpClient.fromEnv();

// Only when a specific key must be injected
AnthropicClient injected = AnthropicOkHttpClient.builder()
    .apiKey("your-api-key")
    .build();
```